Anthropic's average monthly active recipients in the EU is a DSA measure of the use of its online services in the European Union, averaged over six months. For the six-month period ending 31 October 2025, Anthropic calculated this average and concluded that it fell well below 45 million. That number is the threshold set out in Article 33(1) of the DSA.